**Design note: approval logic and audit logging for a Claude Managed Agents client**

This note covers how a TypeScript client decides on tool calls that need approval and what it records about permission decisions.

**Which calls need a decision.** A call evaluates to `ask` in two situations: its tool uses `permission_policy: { type: 'always_ask' }`, or its tool uses `{ type: 'auto' }` and the server came to no determination.

**Who decides.** The function `approve(event)` is application code that we write. It can put the question to a person or apply a rule of our own. In unattended runs it returns false, so the call is denied. For each `agent.tool_use`, `agent.mcp_tool_use` or `agent.custom_tool_use` event in the stream loop with `evaluated_permission === 'ask'`, the client sends:

```ts
await client.beta.sessions.events.send(session.id, {
  events: [{
    type: 'user.tool_confirmation',
    tool_use_id: event.id,
    result: (await approve(event)) ? 'allow' : 'deny',
  }],
})
```

**What the agent learns.** `result` has two possible values, `'allow'` and `'deny'`. The optional `deny_message` field is passed back to the agent so that the model knows the reason for a refusal. We attach it only to denials, since it is used solely with `result: 'deny'`.

**What gets logged.** For audit, the client records `event.evaluation`, specifically its `type` and `reason_code`. Known reason codes for server denials under `auto` are `'high_risk'` and `'indeterminate'`.

**Unfamiliar values.** The logger must cope with a `type` or `reason_code` it has not seen. It branches on the values it knows and lets any other value pass through without treating it as a failure.